**Headers accepted by the Get Review Notice endpoint**

*Q: Since the review notices endpoint is in beta, do I have to send `anthropic-beta`? And what about a version header?*

Both headers are listed as optional. The Get Review Notice endpoint of the Claude API, `GET /v1/compliance/review/notices/{notice_id}`, which reads one compliance review notice from Anthropic to your organization, accepts `anthropic-version`, a string, and `anthropic-beta`, an array of `AnthropicBeta` values. This request sets the version header and leaves `anthropic-beta` out:

```bash
curl https://api.anthropic.com/v1/compliance/review/notices/$NOTICE_ID \
    -H 'anthropic-version: 2026-10-21' \
    -H "Authorization: Bearer $ANTHROPIC_API_KEY"
```

The key in the `Authorization` header can be an Admin API key with the `read:compliance_review_cases` scope.